Priyanka's team writes its backend in a language with no SDK support for Zoom RTMS, and she needs live meeting audio and transcripts to reach that backend. She wants to see every message that crosses the wire so that she can rebuild the exchange herself.

The Zoom plugin for Claude, kept in the `partner-built` folder of the `anthropics/knowledge-work-plugins` GitHub repository, covers this case in its RTMS skill. The file `skills/rtms/examples/manual-websocket.md` implements the full RTMS protocol without the SDK. RTMS is the Zoom protocol that delivers audio, video, transcript, chat and screen share data over WebSockets. The example names three uses: languages without SDK support, custom protocol requirements, and learning the underlying protocol. Priyanka falls under the first, and she can port the example's handshakes, heartbeats and message handlers into her own language.